On June 3, 2026, Marek, an Owner at a manufacturing company on Claude Enterprise, picked the groups that should reach Anthropic's human team and saved. A day later nothing seemed different for his users, and organization settings displayed a notice about pending changes. He suspected a mistake on his part.

The schedule explained it. The Support contacts setting was scheduled to become available in organization settings on June 1, 2026, ahead of the date when it began to apply. Settings configured between June 1 and June 8, 2026 don't affect support routing during that window, and organization settings show a notice that changes are pending until the feature takes effect. Marek's choices were waiting for June 8, 2026, the date set for the feature to take effect for all Enterprise plan organizations.